**Before I add the Propper plugin to Claude, I'd like to know what it actually hooks up to. I've heard it connects to mcp.propper.ai. Is that right?**

Yes. The Propper plugin for Claude includes a connector, itself named Propper, and the marketplace listing says that it connects to mcp.propper.ai. That connector appears under "What's included" on the listing, alongside the plugin's skills, such as agreement-starter-pack and extract-contract-dates. The plugin as a whole is for creating, sending and tracking agreements for e-signature, which covers generating documents from templates, placing signature fields, routing for signing and monitoring status.